An agent's call reached the right service, yet it carried the opaque placeholder and not the real key. In Claude Managed Agents (beta), an environment variable vault credential produces that result in two ways. The destination may fall outside the hosts the secret is substituted for, or the placeholder may have been sent in a part of the request that is disabled, where it travels on untouched. The host list is `allowed_hosts` within `networking`. The request parts are set by `injection_location`, which works independently of that list.